**`OrgCoworkDisabled`**

`OrgCoworkDisabled` is an activity object in the Claude API's compliance activities feed, returned by `GET /v1/compliance/activities` with the type `org_cowork_disabled`. It records that Cowork was disabled for the organization. The opposite change has its own type, `org_cowork_enabled`. Passing the type in the `activity_types[]` query parameter limits the results to these activities:

```
GET /v1/compliance/activities?activity_types[]=org_cowork_disabled
```